One conversation per issue is the rule to follow when contacting Claude support. Opening a second request for the same problem creates a duplicate, the duplicate has to be re-triaged, and the answer usually arrives later as a result. A user who hasn't heard back should reply in the existing conversation, either in the support messenger or by email.